**For artifact moves in the Compliance API, how do I get the from-folder and the to-folder? Sometimes one of them is missing.**

Each `claude_artifact_moved` activity from `GET /v1/compliance/activities` has two optional folder fields, both holding tagged IDs of the form `cfld_...`. The destination is `parent_claude_artifact_folder_id`, the folder the artifact was in after the move. The origin is `previous_parent_claude_artifact_folder_id`, the folder it was in before.

A missing value means something different for each field. An absent `parent_claude_artifact_folder_id` means the artifact was left in no folder. An absent `previous_parent_claude_artifact_folder_id` is ambiguous: either the artifact was in no folder beforehand, or the earlier folder could not be determined. Avoid treating a missing previous folder as proof that the artifact was unfiled.